**Q: A while back I set up a few scheduled tasks through Dispatch in Claude Cowork. My understanding is that they've stopped running on my machine since the retirement. Can you confirm?**

Your understanding is correct. Since Anthropic retired Dispatch in Claude Cowork, announced in the Claude changelog on December 11, 2026, scheduled tasks that were created in Dispatch no longer run on your computer. A second thing stopped along with them: you can no longer send Dispatch messages. Both changes apply to all users, because Dispatch was retired for everyone.